**Q: Finance wants cuts. With a Claude advisor as a safety net, is turning down the main model's effort a low-risk place to trim?**

It carries a specific risk: the main model, called the executor, can stop asking the advisor for help. Anthropic saw this on SWE-bench Pro in measurements on earlier models. One pairing consulted its advisor on most tasks at the default effort, then on few tasks once effort was lowered. At that point the pairing scored below the executor running alone at its default effort.

An advisor helps only when it is consulted. If you test lower effort, watch the consult rate along with the score, and restore the executor's effort if consultations collapse.